Claude revised a board game's rulebook six times in one chat, and the studio's developer wants draft four for a playtest handout. He passes the rulebook's `id`, reusing code written for binary files.

The rulebook is an artifact, a versioned document listed in an assistant message's `artifacts` array. In the Compliance API for Claude Enterprise, Download artifact content takes a `version_id`, not the stable `id`, and each revision has its own. It returns JSON: `content` holds exactly that version's text, alongside `title` and `artifact_type`.

Get artifact metadata computes `size_bytes` and `md5` over the UTF-8 encoding of the text, so verification targets `content` and never the whole response body. In Python, with both responses parsed:

```python
text_bytes = artifact["content"].encode("utf-8")
assert len(text_bytes) == metadata["size_bytes"]
```

The MD5 check runs over the same `text_bytes`.